Ask who picks the next step after a helper agent finishes, and the answer identifies the delegation method in Claude Managed Agents (beta). If a program that Claude wrote earlier routes the context and results onward to other agents, and Claude takes no direct part, the session is running a dynamic workflow. If the session's agent assigned the task personally, reads the report and then settles what happens next, it is delegating to subagents.